`claude_chat_created` and `claude_chat_viewed` are Activity Feed types that help diagnose this 404 from the Claude Compliance API:

```text
Chat conversation not found: 'claude_chat_01H5CWunD7RpVJ5bHa8RCkja'
```

Compare the chat ID in the request with a recent activity of either type. When such an activity is recent and the read keeps failing, the chat was hard-deleted, either through the API or by retention-policy expiry, or it belongs to an organization that lies outside the scope of the calling key.